# Troubleshooting: Claude Desktop asks you to sign in again (Claude for Government)

**Symptom.** You use Claude Desktop with a Claude for Government account, you come back after time away, and the app asks you to sign in again.

**Cause.** In Claude for Government, a session in the app ends after a period of inactivity. Your agency sets the length of that period.

**Fix.**

1. Select the **Sign in again** button in Claude Desktop.
2. Wait for your browser to open.
3. Finish signing in there. The app then reconnects.

Your chats stay on your computer.

**If the app still isn't working.** Questions about the app go to your IT help desk. The help desk may ask for a diagnostic report, which is a file that you export from Claude Desktop:

1. Open Claude Desktop and go to **Help > Troubleshooting > Generate Diagnostic Report**. On Windows and Linux, look for **Help** inside the application menu (☰).
2. Click **Export to file**.
3. Review what the report contains before you attach it to your ticket or share it any other way, so that you know what you are sending.

**If the question is about what you are allowed to use.** Access and usage allowance are matters for a different person. Take those questions to your organization's owner, and keep the IT help desk for questions about the app.